The team behind an issue-triage service wants its agent to have general tools plus GitHub access, with no web browsing, since the job never calls for it. Their prompt says "do not search the internet", and they would rather switch it off in configuration.

In Claude Managed Agents, the agent toolset can sit beside an MCP toolset (tools from a server declared in `mcpServers`, here named `github`) in the agent's `tools`. This array for `$client->beta->agents->create` disables web fetch and web search and sets the auto permission policy, under which a call can pause for approval. It needs Claude PHP SDK 1.0.0 or later, and all classes are in `Anthropic\Beta\Agents`.

```php
$tools = [
    BetaManagedAgentsAgentToolset20260401Params::with(
        defaultConfig: BetaManagedAgentsAgentToolsetDefaultConfigParams::with(
            permissionPolicy: BetaManagedAgentsAutoPolicy::with(),
        ),
        configs: [
            BetaManagedAgentsWebFetchToolConfigParams::with(enabled: false),
            BetaManagedAgentsWebSearchToolConfigParams::with(enabled: false),
        ],
    ),
    BetaManagedAgentsMCPToolsetParams::with(mcpServerName: 'github'),
];
```